**Anthropic Human Review and EFS: two reasons a workspace change is refused**

Anthropic Human Review can't be turned off, and Enterprise Frontier Safeguards (EFS) can't be turned on, in two situations that a platform offering EFS to its customers may meet on Claude Platform. The first is that the Compliance API is off, and turning it on resolves the refusal. The second is that the target is the Default Workspace, where the remedy is to make the change on some other workspace.